**Memo to an analyst writing a first Agent Skill**

You asked whether an Agent Skill for summarizing documents can have a workflow, given that it contains no scripts. It can. The checklist pattern fits any complex, multistep process, with code or without.

Write the workflow in `SKILL.md`, the Skill's main instruction file. If the process is particularly complex, start with a checklist in a code block and tell Claude to copy it. Claude pastes it into its response and checks items off, so you and Claude can both follow the progress. Anthropic's research synthesis example uses this one:

```
Research Progress:
- [ ] Step 1: Read all source documents
- [ ] Step 2: Identify key themes
- [ ] Step 3: Cross-reference claims
- [ ] Step 4: Create structured summary
- [ ] Step 5: Verify citations
```

Below the checklist, give each step a bold heading, such as `**Step 2: Identify key themes**`, and put the instructions under it. Steps written out in order keep Claude from passing over critical validation.

In that example, the instructions have Claude do the following. It reviews every document in the `sources/` directory, noting main arguments and evidence. It looks for themes that recur and for places where the documents agree or conflict. It confirms that each major claim really appears in the material. It organizes the summary by theme, giving the main claim, the supporting evidence and any conflicting viewpoints. Finally, it checks that each claim cites the right document, and returns to Step 3 if citations are incomplete.